**Getting schema-shaped JSON from Claude with no prefilled text**

An application needs Claude's reply as JSON that matches a schema, and it can't rely on a prefill, the final `assistant` message that only Claude 4.5 and earlier models accept. Close the Messages API conversation with a `user` message and let the Claude API hold the response to your schema. The feature that does this is structured outputs, and its request setting is `output_config.format`.